Talk to your Anthropic account team before cutting off Anthropic's access to a bucket whose record you aren't permitted to remove. Two cases lead there in customer-owned storage for the Enterprise Frontier Safeguards (EFS) beta. In the first, the organization is on Claude Platform on AWS and a workspace has already used the bucket. In the second, the organization is on Claude Platform with an Amazon S3 bucket, and Anthropic's records don't show that it uses Claude only for internal tools. In both cases, the bucket's storage destination can't be deleted.